**Hobby project, tiny budget. What does Claude Haiku 5.5 cost, and is its context window smaller than the other models'?**

Claude Haiku 5.5 is priced from $0.10 per million input tokens and $0.50 per million output tokens. "From" marks a starting price, so check Anthropic's full price list when you estimate costs. The context window is not smaller: Haiku 5.5 has 1M tokens of context and 128K tokens of maximum output on the synchronous Messages API, matching Claude Opus 5.6 and Claude Sonnet 5.6. Haiku 5.5 uses adaptive thinking, in which the model decides how much to think, steered by the effort parameter, which defaults to `medium` on the Claude API. Its reliable knowledge cutoff is June 2026.